**Is `attachment` on an external key a true/false flag?**

I typed `attachment` as a boolean in my client for the Claude API's Get External Key call, assuming it just says whether the key is attached. Also curious what `geo` and `display_name` look like.

It's not a boolean in the example response of this beta endpoint (`GET /v1/organizations/external_keys/{external_key_id}`), which returns a CMEK external key config. There, `attachment` is an object with its own `type` field, set to `"attached"`. The `geo` value is `"us"` and `display_name` is `"prod-us-key"`:

```json
{
  "attachment": {
    "type": "attached"
  },
  "display_name": "prod-us-key",
  "geo": "us"
}
```

Change your type to an object and read `attachment.type`.